**What "Organization default" means in the Environment picker**

**Organization default** is the label that Claude Tag's **Environment** picker shows for a scope (a channel, a workspace or the whole organization) on which no environment has been chosen. The label doesn't guarantee that sessions run on the organization's default environment. They may instead run on an environment chosen in a channel rule that matches the channel's name, on the workspace, or on the **Slack** page.